**Event history** in AWS CloudTrail is where you check who reaches an Amazon S3 bucket used for Enterprise Frontier Safeguards (EFS), a beta feature on Claude Platform. Open it in the `us-east-2` region. That region applies even when the bucket itself is in a different one. The entries to review are the `AssumeRole` calls into the IAM roles that your setup created.